A pet-insurance startup keeps its database layout and its querying rules jumbled together in one instructions file for Claude. The developer knows that more tables may arrive and dreads how tangled the file will get.

With an Agent Skill on Claude Platform, the content can be spread across files. Claude reads the main `SKILL.md` when the Skill becomes relevant and reads additional files only as needed. Improving this information architecture is a step in Skill authoring, and he doesn't have to rearrange things by hand. He asks Claude A, the instance that helps design and refine the Skill, to organize the content more effectively, and he gives the reason:

```text
Organize this so the table schema is in a separate reference file. We might add more tables later.
```

The next step is testing the reorganized Skill on similar tasks with Claude B, a fresh instance that has it loaded.